The ip-legal plugin's `cease-desist` skill, in Anthropic's claude-for-legal repository, matches the consequence language of a cease-and-desist letter to the enforcement posture, a setting in the user's practice profile with three values. Under an aggressive posture the letter threatens specific relief: an injunction, statutory damages under 15 U.S.C. §1117 / 17 U.S.C. §504, and attorneys' fees. Under a measured posture it says "we reserve all rights." Under a conservative posture it says "we'd like to discuss before considering further steps."